Kenji edits a regional travel magazine with four writers, none of whom wants to learn a new interface just to ask an AI for help. He wonders whether they could hand off work to it the way they already do with each other.

In Ambiguous, a workspace for human-AI collaboration listed in the Claude marketplace, the answer is yes according to its listing. An AI coworker there is an AI agent with its own identity in the team's apps, and people can reach it in four ways. They can send it an email, message it in chat, assign it a task, or @mention it in a comment. A writer reviewing a draft could tag the AI coworker in a comment, while Kenji could assign it a task or drop it a chat message.